**Number sometimes, text other times**

*A quiz answer in my app might be 2.5 or might be a phrase like "not enough information". I assumed a Claude structured outputs model in Ruby allows one type per field, so I planned two optional fields. Is that the only way?*

One field can cover both cases. The Ruby SDK provides `Anthropic::UnionOf[T1, T2]`, a union type, which lets a value match either listed type. In the JSON schema, the SDK maps it to `anyOf`.

```ruby
class QuizAnswer < Anthropic::BaseModel
  required :answer, Anthropic::UnionOf[Float, String]
end
```

Here `answer` is a required field whose schema is an `anyOf` over the two types. `UnionOf` combines types, while its sibling `Anthropic::EnumOf[:a, :b]` restricts a field to particular values, so choose according to which of those you need.